**Q: I figured I could leave a `/loop` pending in a remote Claude Code session and it would keep the session's container running while I'm away. Will that work?**

No. In remote sessions, a pending loop doesn't keep the container alive, so `/loop` can't be counted on to hold the environment open. That limitation is the reason Claude Code 2.1.172, released on June 10, 2026, stopped promoting `/loop` in remote sessions. If you used to see the command suggested there and no longer do, that release explains it. The change concerned remote sessions only, where the session runs in a container that a waiting loop won't sustain.